Launched by Anthropic on September 10, 2025, the Claude Code Analytics API let organizations read usage metrics for Claude Code from their own programs. The metrics were aggregated by day. Among them were three kinds of data: productivity metrics, statistics on tool usage, and cost data. Its subject was Claude Code usage, and access to the numbers was programmatic.